`requiredMinimumVersion` is a setting that an administrator places in a computer's Claude Code managed settings to keep older versions of Claude Code from starting. It matters for organizations that deliver `hooks` and `statusLine` from the Enterprise Admin Console, because those two settings need Claude Code 2.1.336 or later. A version before 2.1.336 ignores both settings, yet it keeps using the organization's connection.